**`ENABLE_TOOL_SEARCH=auto`**

The `auto` value of the `ENABLE_TOOL_SEARCH` environment variable makes tool search in the Claude Agent SDK conditional on size. Tool search, the on-demand loading of tool definitions, starts off, and definitions load upfront. Once the definitions it is able to defer reach 10% of the model's context window, it activates. After activation it can stay on for the same conversation, even if those definitions later fall below 10%.